**Q: I'm new to the pull request review crew from claude-quickstarts. Does it come with anything stronger than the default approval check, which any workflow in the repo can set?**

Yes, Anthropic's pr-review-crew quickstart includes a hard gate, a workflow named `gate.yml`. By default the check `review-crew / people`, which counts how many people approved a pull request, is set by the GitHub Actions app that all of a repository's workflows share. The hard gate moves that check to your own GitHub App. You install it by copying `ci/gate.yml` into `.github/workflows/`. The file alone is not enough: you also make and install the App, store its id, key and slug, set `gate = "app"` under `[review]`, and pin the required check to your App.